The logs of a bicycle-parts store show the same failure again and again. A customer returns to an old chat, the cart was cleaned up long ago, and the server that Henrik wrote answers every request with "invalid argument". Nothing in that message explains what went wrong.

Henrik's Model Context Protocol (MCP) server uses state handles, identifiers such as `basket_id` that a creation tool returns and later calls pass back. SEP-2567 (created 2026-03-11, status Final) recommends, as non-normative guidance, that a tool receiving a handle for expired or destroyed state say so in its error. In place of "invalid argument", `add_item` should answer "basket `bsk_a1b2c3` has expired". According to the proposal, a clear expiry error lets the model recover by calling the `create_*` tool again, here `create_basket`, whereas an opaque error typically leads to retries or failure.